Non-promptable status for an offering built on Claude rests on a restriction that the product applies to end customers. There are three ways to satisfy it: restrict their input, meaning what they can send; restrict their output, meaning what they can see; or restrict both. The product itself has to enforce whichever restriction is chosen, since a system prompt helps but is not enough without it.